**How many tools does the Jotform connector for Claude have, and what are the general-purpose ones?**

Its listing in the Claude marketplace shows 24 tools in total. Six of them have general names not tied to forms, submissions, apps or documents: `search`, `fetch`, `upload_file`, `get_teams`, `api_request` and `send_feedback`. The other 18 include form tools such as `create_form` and `edit_form`, submission tools such as `analyze_submissions`, and others such as `create_app`, `generate_qr_code` and `create_sign_document`. Jotform's listing gives each tool's name without further detail.